**Q: Zoom Meeting SDK for Web: is `enableFullHD` the flag for 720p?**

No, 720p is controlled by `enableHD`. The Meeting SDK web reference in the partner-built Zoom plugin for Claude sets both flags in `client.init()`. Setting `enableHD: true` enables 720p, and it defaults to true for SDK 2.8.0 and later. Setting `enableFullHD: true` enables 1080p for webinar attendees, and it applies to SDK 2.9.0 and later.

```javascript
await client.init({
  zoomAppRoot: document.getElementById('meetingSDKElement'),
  language: 'en-US',
  enableHD: true,
  enableFullHD: true,
});
```

The 720p flag has further requirements outside the code, including SharedArrayBuffer being available and Zoom Support enabling 720p on your account.